**Q: When I name a target stack, I hear the code-modernization preflight actually builds something in it instead of just reading a version number. Correct?**

Correct. If you pass a target stack, `modernize-preflight` tells Claude to prove it with a throwaway project, not a version string. Claude works in a scratch directory made with `mktemp -d`, outside `legacy/$system` where your code lives. There it creates the smallest project the stack allows, restores, builds, and runs one passing test with the stack's real package manager and test framework. Afterwards it deletes the project. A target that cannot build in your environment is reported as a finding.